Insights is one of the capabilities listed for the Zoho CRM connector in the Claude marketplace. It lets Claude query both standard and custom modules in Zoho CRM with COQL, the means the connector names for writing these queries. Filtering, sorting, grouping, and pagination are supported in those queries. The same capability lets Claude explore the modules themselves and their field schemas.